**Another team owns the agent my deployment runs. What do I put in the `agent` field?** *All the `ant apply` examples I've seen use file paths, and I have no file for it.*

Put the agent's ID there. `ant apply`, the `ant` CLI command that creates and updates Claude API resources from files, uses relative paths for resources your files manage. For anything they don't manage, write the ID, such as `agent_...` or `skill_...`:

```yaml
agent: agent_011CYm1BLqPXpQRk5khsSXrs
```

A value that is neither a path, an ID, nor a GitHub skill URL goes to the API exactly as you wrote it. For example, this entry in an agent's frontmatter is passed through unchanged:

```yaml
skills:
  - {type: anthropic, skill_id: xlsx}
```